To bring forward the finish time of an entire job on the Claude API, look at how its tasks are sent. Tasks that don't depend on each other can run concurrently, until rate limits cap the gain. Another route is to send several items per request, known as packing. The model's input differs once items are packed, so confirm on the project's eval that quality held before counting it as a win.